**An agent that fields one request after another**

An internal helper built on Claude Managed Agents might be asked about a repository twenty times in a day, each question different from the last. No single deliverable exists here, and defining a graded outcome for every answer is not the intended pattern. The same holds for back-and-forth conversation, and for runs whose effect is an edit to records elsewhere, such as updating tickets, with no artifact left behind. All three kinds of session begin with a `user.message` event. Reserve `user.define_outcome` and its rubric for jobs that end in one checkable result.